A site reliability engineer runs a nightly code review agent from cron. One night the agent writes a very long reply, and the log file becomes unreadable. She also cannot tell which tools the agent reached for.

The Python Claude Agent SDK streams messages from `query()`, so she can decide per block what reaches the log. The Claude Cookbook recipe "Build a scheduled repository reviewer" (published August 26, 2026) does this in its `run_review` runner. Each non-empty `TextBlock` of an `AssistantMessage` goes through `clip`, the recipe's own length cap, which leaves a visible marker on any cut line. The name of each `ToolUseBlock` is appended to a list of attempted tools.

```python
async for message in query(prompt=prompt, options=options):
    match message:
        case AssistantMessage(content=blocks):
            for block in blocks:
                match block:
                    case TextBlock(text=text):
                        line = text.strip()
                        if line:
                            print(f"[{label}] {clip(line)}")
                    case ToolUseBlock(name=tool_name):
                        outcome.tools_attempted.append(tool_name)
```

A structured-output run usually emits little prose, so the logged findings come from the structured payload rather than from streamed text.